A travel planner's Java backend asks Claude for a city overview and also looks up hotels. The hotel lookup starts only after Claude answers, and the developer wants both under way together.

`AnthropicClient`, the default client in the Anthropic Java SDK, is synchronous, so `create` returns the finished `Message`. Calling `async()` on that same client switches the request to asynchronous execution and yields a `CompletableFuture`, Java's handle for a result that arrives later.

```java
AnthropicClient client = AnthropicOkHttpClient.fromEnv();

MessageCreateParams params = MessageCreateParams.builder()
    .maxTokens(1024L)
    .addUserMessage("Give a short overview of Lisbon for visitors.")
    .model(Model.CLAUDE_OPUS_5_6)
    .build();

CompletableFuture<Message> message = client.async().messages().create(params);
```

The hotel lookup can follow this line while the Claude API request is pending. Code elsewhere that prefers synchronous calls keeps using `client.messages().create(params)`.